Charting data and building a website call for different packages, and there is no need to squeeze both sets into a single container configuration. On Claude Managed Agents, a developer can define one configuration for data visualization and another for web development, then reuse each whenever that kind of work comes up. These reusable templates are environments, and a session selects the one that suits its task with the required `environment_id`.